"How does the retry logic work?" is the message Mei, a new backend hire, is about to send to `@Claude` in her team's Slack channel. She assumes Claude already has the team's code open, since an admin granted the repository to the channel last week.

That assumption is wrong for Claude Tag. A session starts with no repositories checked out, and Claude clones one only when the request names it. A grant makes a GitHub repository reachable from the channel, but the request still has to say which repository is meant. Mei should put the name in her first message:

```text
@Claude in acme/data-pipeline, how does the export retry logic decide when to give up? Name the files involved.
```

The phrase "in acme/data-pipeline" is what prompts the clone. Claude then reads the code in an isolated workspace and answers in the thread.